**Q: When Claude Fable 5 falls back to Opus 4.8, is the retry stuck with my original settings? I'd like a bigger token limit there.**

You can change them. Each entry in the Messages API `fallbacks` array may override `max_tokens`, `thinking`, `output_config` and `speed`, and the override applies to that attempt only:

```json
{
  "model": "claude-fable-5",
  "max_tokens": 1024,
  "fallbacks": [
    { "model": "claude-opus-4-8", "max_tokens": 8192, "thinking": {"type": "disabled"}, "speed": "fast" }
  ],
  "messages": [{ "role": "user", "content": "Hello, world" }]
}
```

Two conditions apply. Overriding `output_config` or `speed` needs the same beta headers as the corresponding top-level fields, in addition to `server-side-fallback-2026-06-01`. Also, the request with an entry's overrides merged in must be a correctly formatted direct request to that entry's model. Server-side fallback is available on the Claude API and Claude Platform on AWS.